Most of the background for a marketing lead's campaign proposal sits in a team chat channel, and she would rather not retype it. Anthropic's doc-coauthoring skill, from the anthropics/skills repository, tells Claude how to handle this while gathering context.

If integrations are available, such as Slack, Teams, Google Drive, SharePoint or other MCP servers, Claude mentions that they can pull in context directly. When she names the channel, it says the content will be read now and uses the appropriate integration. If no integrations are detected and she is in Claude.ai or the Claude app, Claude suggests enabling connectors in her Claude settings, which allow context to be pulled from messaging apps and document storage. When a channel or document she mentions can't be reached, Claude explains the lack of access and suggests enabling connectors or pasting the relevant content directly.